**Tips for speeding up a workflow built on programmatic tool calling? It's a multi-step inventory audit on the Claude API.**

Two habits help. Programmatic tool calling runs Claude's script inside a code execution container, so the first habit is to reuse that container when your audit spans several related requests. Reuse maintains state from one request to the next. The second is to batch: when possible, group similar operations into one code execution, such as checking stock at 30 warehouses in a single script instead of spreading the checks across 30 executions. While tuning, monitor container IDs to confirm that reuse is really happening. The feature needs the code execution tool at version `code_execution_20260120` or later and a supported model, such as Claude Sonnet 5.6 or Claude Opus 5.6.